**When an MCP server drops or its sign-in expires during a Claude Code session**

A Model Context Protocol (MCP) server can be lost partway through a Claude Code session. As of release 2.1.273 on September 15, 2026, Claude Code raised a notification once such a server had disconnected and its automatic attempts to reconnect had been abandoned. The same release reworded the error for a server sign-in that ran out mid-session so that it told the user how to authenticate again. In both situations the message named one command: `/mcp`.